**Q: Is `my-api-key` OK as the variable name for a Claude API vault secret? And can I rename it afterwards?**

The answer to both is no. On an `environment_variable` credential, created with the beta endpoint `POST /v1/vaults/{vault_id}/credentials`, the `secret_name` field is the name of the environment variable. It must be 1 to 255 characters long and match `^[A-Z_][A-Z0-9_]*$`. That pattern allows uppercase letters, digits and underscores, and the first character can't be a digit. `my-api-key` breaks it with lowercase letters and hyphens, and `2FA_KEY` breaks it by starting with a digit, while `MY_API_KEY` and `_KEY2` both match. Settle on the name before you send the request, because `secret_name` is immutable after the credential is created.